**Q: I like to know what a plugin exposes before adding it. Which tools come with SlidesGPT in the Claude marketplace?**

SlidesGPT, the presentation plugin in the Claude marketplace, provides two tools, and its listing names them under the heading "Tools". One is `create_slides` and the other is `apply_theme`. The listing gives these names as a short list next to its description of the plugin, which says SlidesGPT generates presentation slides from a topic you name and lets you choose layouts and themes. The presentations can then be exported to PowerPoint, the listing says.